**How do I look up one specific run of a Managed Agents deployment over the Claude API?**

Use the Get Deployment Run endpoint, which is in beta. It is a `GET` request to `/v1/deployment_runs/{deployment_run_id}`, where the last path segment is the unique identifier of the run you want. A deployment run is the record of a single execution of a deployment, and this call retrieves one of them.

```bash
curl https://api.anthropic.com/v1/deployment_runs/$DEPLOYMENT_RUN_ID \
    -H 'anthropic-version: 2026-10-21' \
    -H 'anthropic-beta: managed-agents-2026-04-01' \
    -H "Authorization: Bearer $ANTHROPIC_API_KEY"
```

A successful call returns status 200 with a `BetaManagedAgentsDeploymentRun` object describing that execution.